A tailoring shop's order assistant should light a "working" badge when the agent starts, print its reply, and turn the badge off when the turn ends. So far the developer has faked this with a timer.

The event stream of a Claude Managed Agents session (beta header `managed-agents-2026-04-01`, path `/v1/sessions/$SESSION_ID/events/stream`) supplies real signals. A simple turn opens with `session.status_running` and closes with `session.status_idle`, and the agent's `agent.message` output arrives between them. The closing message looks like this:

```
event: session.status_idle
data: {"type":"session.status_idle","id":"sevt_...","stop_reason":{"type":"end_turn"},"processed_at":"..."}
```

The badge goes on at `session.status_running`, text from each `agent.message` is printed, and the badge goes off at `session.status_idle` when `stop_reason.type` is `end_turn`. `stop_reason` is an object, so the code reads its `type`. One exception needs separate handling: on `requires_action` the agent is not finished, and the session is waiting for a tool confirmation or a custom tool result.